Three optional dimensions, `context_window`, `speed` and `inference_geo`, can group results from the cost and usage endpoints of Anthropic's Usage and Cost Analytics API. When per-token Claude API rates are derived by dividing cost by usage, each one should be added wherever prices differ by it. The addition is made on both reads, alongside `model` and `service_tier`. If price varies by speed, for instance:

```
GET /v1/organizations/analytics/cost
  group_by[]=model
  group_by[]=service_tier
  group_by[]=speed
  group_by[]=token_type

GET /v1/organizations/analytics/usage
  group_by[]=model
  group_by[]=service_tier
  group_by[]=speed
```